What does a ferry operator's passenger bot show on screen once the forecast has been handed back to Claude? The developer has sent the second Claude Messages API request, the one carrying the `tool_result` block with the function's output, and has to locate the sentence for the passenger. In Anthropic's example on `claude-opus-5-6`, the closing response holds a `text` content block with the answer and stops with `end_turn`:

```json
{
  "id": "msg_018gCsTGsXkYJVqYPxTgDHBU",
  "role": "assistant",
  "content": [{ "type": "text", "text": "Bring a windbreaker, sunglasses, and water." }],
  "model": "claude-opus-5-6",
  "stop_reason": "end_turn",
  "usage": { "input_tokens": 720, "output_tokens": 41 }
}
```

The bot checks `stop_reason` first. With `end_turn` the loop is over, so it displays the `text` field of the block whose `type` is `"text"`. A `tool_use` value would call for another request.